Reporting an adjacent problem instead of fixing it, and building onto the current structure, are what Anthropic observed from Claude Fable 5.2 under one condition: the prompt never said who owns the code. The observation comes from testing on small coding tasks and describes a tendency. If you see this pattern after moving to Claude Fable 5.2, look at what your prompt says about code ownership, because that wording matters to the model's behavior.